Employees at an architecture firm keep asking the IT administrator, Samuel, to allow Zoom add-ons. He wants a dashboard to review those asks, decide on them, and set which add-ons are cleared in advance.

The Zoom Marketplace App API has app request endpoints for this. Their OAuth scopes, the permission strings each call needs, are listed in `granular-scopes.md` in the Zoom plugin for Claude (Anthropic's knowledge-work-plugins repository):

- Get an app's user requests: `marketplace:read:app_request:admin`
- Update an app's request status: `marketplace:update:app_request:admin`
- Add app allow requests for users: `marketplace:write:app_request:admin`
- Update the app pre-approval setting: `marketplace:write:app_pre_approve:admin`
- Get a user's app requests: `marketplace:read:list_user_app_requests` or `marketplace:read:list_user_app_requests:admin`

Viewing requests by app and viewing them by user take different scopes, and only the by-user call lists a form without `:admin`. Samuel's dashboard shows both views, so it needs both read permissions.